A pattern across countries is not evidence of the same pattern across people. If "Countries with higher X have higher Y", an analyst still cannot conclude that "individuals with higher X have higher Y", since aggregate trends may not apply at the individual level. Making that jump is called the ecological fallacy, and Anthropic's data plugin in anthropics/knowledge-work-plugins names it as a trap in its statistical-analysis skill.